# Design note: keep the tool when you add the skill

**Context.** An MCP server has a tool for filling PDF forms, and the team is adding a skill for the same job, served to Claude through the MCP Skills extension. The question is whether to drop the tool.

**Decision.** The tool stays in `tools/list`, and the server accepts calls to it even when a request declares the Skills extension.

**Reasoning.** Skills don't reach every user. In Claude chats, skills from connectors load on the web and in the desktop and mobile apps, for the Pro, Max, Ultra, Team and Enterprise plans. Members who sign in on Team or Enterprise get them only after their organization turns skills on, and Anthropic keeps skills off for some connectors. Claude can also ask the user before it loads a skill. Chats and Claude Code setups that can't load skills can still get the server's tool list, so the tool remains available to them.

**Client capabilities don't gate the skills.** The server declares the extension and answers `skills/list`, `skills/get` and `resources/read` whether or not a request's client capabilities name the extension. Claude Code v2.1.332 or later names it on `skills/list` and `skills/get`.

**One more handler.** Claude Code also calls `resources/list`. The server returns an empty list there, which is enough.